The customer-research skill, part of Anthropic's customer-support plugin, tells Claude to be transparent about limitations when connected sources are insufficient. It supplies two example statements. One reads: "This answer is based on web research only — please verify against your internal documentation before sharing with the customer." The other reads: "I found a possible answer but couldn't confirm it from an authoritative internal source."